A research fellow in a hurry skips ahead to the treatment chapters of a protocol, and the process stops with an error. This is the intended behavior of Step 3 in the clinical-trial-protocol skill (anthropics/healthcare repository), which generates Sections 6-7. The step tells Claude to read `waypoints/02_protocol_metadata.json`, check that `step_2_status` is "completed", and check that `waypoints/02_protocol_foundation.md`, the output of Step 2, exists. If Step 2 is not completed, the instruction is to show this message and exit:

```
Error: Step 2 must be completed before Step 3.
Step 2 status: [current status]

Please complete Step 2 first to generate protocol foundation (Sections 1-6).
```

The fix for the fellow is to finish Step 2 and then return to Step 3, which later reads the foundation file for the study design, endpoints and population.